**Worker log: the place to audit memory conflicts**

The worker's log records a warning when a memory store conflict discards an agent's edit or deletion in a Claude Managed Agents self-hosted sandbox (beta). The worker is the process you run that downloads stores and syncs changes back, and a conflict is a memory changed both in the store and in the sandbox since the previous sync. No other signal exists. The agent is not notified, and its tool call has already reported success. Checking whether changes were lost means reading that log.